When a skill's instructions grow long, the advice in Agent Skills is to move the detailed reference material into separate files that agents read on demand. A file like `references/REFERENCE.md` can take a detailed technical reference, for example. The line count to stay below is 500, and it applies to the main `SKILL.md`, which is read in full whenever the skill is activated.